**Q: My rule has been "batch all the cache-busting changes and apply them right after compaction." Is that safe for everything on the Claude API?**

Only partly. A natural break, such as the first request after a compaction, is the right moment for changes that invalidate the prompt cache, so the timing in your rule holds.

The exception covers system prompt and `tools` edits. Some Claude models run a prefix check, and on those models a request that edits the system prompt or `tools` can be rejected with a 400 error even at such a break. Take those two kinds of change out of your batch and send them in `messages` instead, where your platform supports it.